**We hit pause as an emergency brake, yet the agent kept working and a colleague even launched another session. Is pause broken?**

It behaved as designed. On a scheduled deployment in Claude Managed Agents (beta), which starts an agent session on a recurring cron schedule, pause has a narrow effect: it suppresses scheduled triggers from that point forward.

Two things stay untouched. A session that was already running when you paused continues its work. Manual runs also remain permitted, so your colleague's call created a session right away. In the Python SDK:

```python
client.beta.deployments.pause(deployment.id)  # cron stops firing
client.beta.deployments.run(deployment.id)    # still creates a session
```

Treat pause as a switch for the schedule and not as a lock on the deployment.